Dog owners using a training app get sensible answers drawn from the trainers' handouts, yet the "see handout" links never render. The developer inspects the Messages API response from `claude-opus-5-6` and finds text blocks with no references attached.

The handouts are sent as `search_result` blocks, and for these blocks citations are disabled by default. They have to be switched on explicitly:

```json
{
  "type": "search_result",
  "source": "https://training.example.com/leash",
  "title": "Loose Leash Walking",
  "content": [{ "type": "text", "text": "Stop walking whenever the leash goes tight." }],
  "citations": { "enabled": true }
}
```

With `citations.enabled` set to `true`, Claude attaches citation references to the response text blocks that draw on the handout, each carrying the supplied source and title. No special prompting is required, although a prompt that asks for only JSON might yield few or no citations. Every search result in the request needs the same setting. In Managed Agents, `agent.message` events don't include citations even when they are enabled.